# Who acts? Routing MCP tunnel problems to the right people

Several MCP tunnel failures in Claude Enterprise can't be fixed by whoever first sees them. This guide sorts them by the party that has to act.

**An Owner together with the person who runs the tunnel stack.** **Limit of 10 tunnels reached** and **Limit of 2 certificates reached** both need a slot freed. Neither removal is casual. Removing a tunnel archives it for good. Revoking a certificate authority (CA) fails requests at once on any install that still uses it, until an Owner adds the CA again or you replace it. The setup 400 `maximum of 2 non-archived certificates` likewise means making room for the new CA.

**Whoever deploys the tunnel.** A setup 400 for an archived tunnel can't be undone, so a new tunnel has to be set up.

**Whoever controls the encryption key.** A 400 for a disabled or revoked customer-managed encryption key ends when the key is turned on again.

**Whoever runs the forward proxy.** The proxy has to pass the `anthropic-beta` header. It's the first check on a setup 401. On a 404 other than `Tunnel not found`, check it and confirm that the images passed release verification. For `certificate signed by unknown authority`, follow the forward proxy page from "Choose what the forward proxy inspects", taking the failed-setup case at **Continue the deployment**.

**The Anthropic account team.** Send them a 400 for your organization's configuration or a 403 `Tunnel management API is not enabled`. Also ask them for tunnel access when **Tunnels** is missing from **Organization settings**, or its link opens another settings page, after confirming the Owner role, the Enterprise plan and that no compliance configuration rules out tunnels. A page that permits only archiving and revoking is expected once the organization has lost the use of tunnels.